**Do I flip EFS on for the workspace first and hook up the bucket afterward, or the reverse?**

The cloud resources come first. Setup of Enterprise Frontier Safeguards (EFS), a beta feature of Claude Platform, happens in the Claude Console in five parts:

1. Get access.
2. Add cloud resources, meaning your storage buckets and encryption keys.
3. Turn on EFS for a workspace.
4. Set a policy for new workspaces, which is optional.
5. Check your setup.

So access and the bucket are both in place before you enable anything on a workspace. You can skip the fourth part, but finish with the check in part five. Do your planning ahead of part one, because some EFS choices can't be undone.